**True or false: self-hosted Claude Managed Agents**

These statements concern the option in which you host the Managed Agents service and its sandboxes on your own infrastructure.

**1. "A team has to try Anthropic's hosted service before it can self-host."**
False. Managed Agents works by defining an agent, starting a session, and exchanging events while Claude works autonomously, and you can start on your own server.

**2. "`cma-server` executes the agent's `bash` commands."**
False. The server handles the API, the agent loop, storage, and model calls, and it never runs shell or file tools. Workers do that in your sandboxes. Each worker is an `ant beta:worker` command or an SDK worker.

**3. "So everything an agent writes runs inside a sandbox."**
False. Dynamic workflows let agents write scripts that run in the server's own process, outside any sandbox. This is separate from the shell and file tools that workers handle.

**4. "Dynamic workflows matter only if someone turns them on."**
False. They are on by default, so a review of how workflows run on your server is needed even when nobody has changed a setting.

**5. "Agents at two trust levels can share one deployment if each gets its own workspace and environment."**
False. That arrangement is what the self-hosted sandboxes security model suggests, but when you host the service, every trust level requires a separate deployment.

**6. "Spotting unusual usage is the operator's task."**
True. Whatever that security model assigns to Anthropic passes to you, and that includes securing the server and hosting memory stores.

**7. "A server with no database keeps sessions across restarts."**
False. Its data is in memory, and restarting erases it. The database to use is PostgreSQL 16 or later.